# How to Send a Zoom Video SDK Command from a Background Thread on Linux

A Linux application built on the Zoom Video SDK may want to send a command-channel message (a custom message to session participants) from a polling thread, an HTTP handler or another non-main thread. Calling `sendCommand()` directly from such a thread returns error code 2, `Internal_Error`. The Zoom plugin's Linux example in `anthropics/knowledge-work-plugins` handles this by moving the call onto the GLib main thread.

**Step 1. Queue the work with `g_idle_add()`.** The example's `CommandHandler` class offers a thread-safe method for this purpose:

```cpp
void CommandHandler::SendToAllFromBackground(const std::string& command) {
    // Thread-safe: g_idle_add queues work onto the GLib main loop
    auto* ctx = new SendCmdContext{m_sdk, command};
    g_idle_add(sendCommandOnMainThread, ctx);
}
```

`SendCmdContext` is a struct holding the SDK pointer and the command string.

**Step 2. Send on the main thread.** The queued function, `sendCommandOnMainThread`, obtains the channel from `getCmdChannel()` and makes this call:

```cpp
ZoomVideoSDKErrors err = ch->sendCommand(nullptr, ctx->cmd.c_str());
```

Passing `nullptr` as the first argument broadcasts to all participants. Passing a user instead, as in `sendCommand(user, msg)`, targets one person, so `SendToAllFromBackground()` is a broadcast.

**Step 3. Call the wrapper from the worker thread.** The sample polling loop fetches data, sends it only when it is non-empty, and sleeps 3 seconds on each pass:

```cpp
void pollingThread(CommandHandler* cmdHandler) {
    while (running) {
        std::string data = fetchDataFromServer();
        if (!data.empty()) {
            // Thread-safe — schedules on GLib main thread
            cmdHandler->SendToAllFromBackground(data);
        }
        std::this_thread::sleep_for(std::chrono::seconds(3));
    }
}
```